**Four SDKs and one CLI lose a legacy API**

TypeScript, Go, Java and Ruby developers, along with users of the `ant` CLI, lose one older way of calling Claude when they install the releases built for API version `2026-10-21`. The missing piece is the legacy Text Completions API, which has no support from newer models and features. Any remaining call to it should be ported to the Messages API as part of the upgrade.